`created_at` on a message in a Compliance API remote session transcript is a commit timestamp. For that reason, two consecutive messages may carry the same value, or their values may be slightly inverted. Claude Enterprise organizations that export these transcripts from the messages endpoint should keep messages in the sequence the API returns and should not sort them again by this field.